**If IT restores my old Claude for M365 data on Windows, will my Instructions come back along with the chats?**

No, you'll have to enter those again. Restoring the earlier store after a Microsoft 365 update brings back only the add-in's IndexedDB databases, a kind of browser storage that holds chat history, uploaded skills, and the add-in's other databases.

Settings are kept separately, in local storage, and the restore leaves the current local storage as it is. That covers the text in the Instructions field and, in Outlook, the Writing style field. Any settings you entered since the update stay in place. Earlier ones you re-enter yourself, from a copy if you kept one.